Anyone looking for the Agent Skills specification should go to https://agentskills.io/specification. That address is the one given by Anthropic's anthropics/skills repository on GitHub, which holds Anthropic's implementation of skills (folders of instructions, scripts and resources that Claude loads for specialized tasks). A reader who opens the repository's spec folder will find no specification text there in `spec/agent-skills-spec.md`, only a short notice of the new location.